**Q: Getting a 409 when removing an org member through the Claude API. Bad request on my side?**

If `error.details.error_code` in the response body is `concurrent_membership_change`, the cause is timing. The Remove User endpoint, `DELETE /v1/organizations/users/{user_id}`, returns this code with HTTP status 409 when another change to the organization's members is in progress.

The fix is to retry the request once that other change completes. This differs from the endpoint's 400 error `cannot_remove_last_member`, where you have to add another member before the removal can go through.